# Same label, different reach: ZDR and HIPAA in Claude Managed Agents

Two data-handling programs are listed for the cloud sandboxes of Claude Managed Agents, a beta product that runs agents in isolated containers: zero data retention (ZDR) and HIPAA. Both carry the status "Not eligible". The details behind the two labels differ.

| | ZDR | HIPAA |
| --- | --- | --- |
| Status for cloud sandboxes | Not eligible | Not eligible |
| Exception | Self-hosted Managed Agents under Legacy ZDR | None; covers all Managed Agents sub-features |

## Reading the ZDR exception

The exception has two conditions, and both must hold. Managed Agents has to be self-hosted, meaning that its sandboxes run on the developer's own infrastructure, and it has to be under Legacy ZDR. An environment of `type: cloud` already fails the first condition. Work that depends on ZDR therefore has no route to it through cloud sandboxes.

## What stays stored

A session, the resource that runs an agent in an environment, holds state. Its transcript does not vanish when the agent finishes working. It persists up to the moment the developer deletes it.

## Which calls the terms cover

The data-handling terms apply to three endpoints:

- `/v1/agents`
- `/v1/sessions`
- `/v1/environments`

Together they match the pieces of a typical run: an agent, an environment that defines its sandbox, and a session that joins the two. For all three endpoints, HIPAA eligibility is absent, and ZDR eligibility is absent apart from the self-hosted Legacy ZDR case.